**Symptoms of an agent that needs context compaction**

A long-running Claude agent may show input tokens climbing linearly, leftovers from finished tasks mixed into the current one, costs that compound with each call, replies that slow down as the context becomes massive, and a history creeping toward the 200k token context window. These five symptoms share one cause: the full conversation, tool results included, is kept and resent. The Claude Cookbook's November 24, 2025 tutorial traced them in a ticket-processing workflow written with the Anthropic Python SDK and addressed them with automatic context compaction, which swaps the history for a summary.